Wanting AI that whole teams could watch and join inside Slack, the online car retailer Carvana built it twice on its own. Its first attempt connected an API call to a few tools in a homegrown agent loop, which sometimes went back for a second pass. Its next attempt came roughly a year before Anthropic's customer case study and wrapped the Claude Agent SDK in a Slack app. These two internal bots were later replaced by Claude Tag.